A school timetable planner keeps one hard-coded model name, and the developer now has to deploy it for districts on Google Cloud, Microsoft and AWS. A single constant won't cover them, because Claude Opus 4.5 has a different ID depending on the platform.

| Platform | Model ID |
| :-- | :-- |
| Claude Models on Google Cloud (Google managed) | `claude-opus-4-5@20251101` |
| Claude Models on Google Cloud (Anthropic managed) | `claude-opus-4-5-20251101` |
| Microsoft Foundry | `claude-opus-4-5` |
| Claude Platform on AWS | `claude-opus-4-5` |

The two Google Cloud offerings differ by one character: the Google-managed one separates the date with `@`, while the Anthropic-managed one uses a hyphen. Foundry and Claude Platform on AWS share the undated form. A per-deployment setting solves the problem. Claude Opus 4.5 is deprecated and retires January 22, 2027; Claude Opus 5.6 is the recommended replacement.